**Will the stream replay what happened before I connected?**

*I believed opening a Claude Managed Agents event stream gave me the turn from the top, so my Go code posts the prompt, does some setup, and connects afterwards.*

It won't. The server-sent events (SSE) stream delivers only events that occur after it opens, so whatever the agent emitted during your setup isn't on it. Reverse the order: call `StreamEvents` first, and send the user message second.

```go
stream := client.Beta.Sessions.Events.StreamEvents(ctx, session.ID, anthropic.BetaSessionEventStreamParams{})
defer stream.Close()

// params is an anthropic.BetaSessionEventSendParams holding the user message
if _, err := client.Beta.Sessions.Events.Send(ctx, session.ID, params); err != nil {
    panic(err)
}

for stream.Next() {
    fmt.Println(stream.Current().ID)
}
```

Both methods live in the Go SDK's beta namespace, `client.Beta.Sessions.Events`. Check `stream.Err()` once the loop ends.